Mei writes a language-tutoring agent in Python on the Claude API and wants it to keep notes on each lesson for next week. She has started drafting a long JSON Schema and a description for a home-made notebook tool.

The Claude API's memory tool fits this need, because it lets the agent write notes to persistent storage outside the context window and read them back in a later session. Its declaration has only a type and a name, with no `description` and no `input_schema`:

```python
MEMORY_TOOL_SPEC = {"type": "memory_20250818", "name": "memory"}
```

Mei adds this dict to the `tools` list of her request. No beta header is needed. The short declaration does not supply the storage: her client code implements the commands `view`, `create`, `str_replace`, `insert`, `delete` and `rename`, so she controls what is stored and for how long.